**Two views of one memory: the live value and its history**

A memory store is a beta feature of Claude Managed Agents that lets an agent carry information from one session to the next. Each entry in the store, called a memory, can be read through the API in two ways, and the two answer different questions.

The first view is the present. `GET /v1/memory_stores/{memory_store_id}/memories/{memory_id}` returns the full content of a single memory, and what it returns is always the latest version. In the Python SDK:

```python
retrieved = client.beta.memory_stores.memories.retrieve(
    mem.id,
    memory_store_id=store.id,
)
print(retrieved.content)
```

The second view is the past. Any mutation to a memory produces a memory version, an immutable record whose ID looks like `memver_...`. The version endpoints serve this retained history, so they are where a developer learns who changed what and when, inspects an earlier snapshot, or finds content to restore.

History is owned by the store, not by the individual memory. As a result, `client.beta.memory_stores.memories.delete(mem.id, memory_store_id=store.id)` leaves the memory's versions in place, and the audit trail extends to memories that no longer exist. Removing sensitive content from that history is a separate operation, redact, which is one of the version endpoints.

The past view has a time limit. A version is kept for 30 days from the moment it is written and might be deleted afterward. One exception applies: a live memory's recent versions are always kept, however old they are. A list of team conventions that is edited twice a year might therefore show versions well past the 30-day mark. A developer who needs history for longer exports the versions through the API.